**Claude Desktop on 3P and the model picker**

Claude Desktop on 3P, meaning Claude Desktop on a cloud provider, fills its model picker according to the organization's own configuration. That differs from Claude Enterprise, where custom roles and model access settings are set in the Claude Enterprise organization. An admin moving an organization from a Claude Enterprise plan to Claude Desktop on 3P should therefore plan to set up these controls again as part of the move.